A craft brewery takes some payments through a system that Claude's month-end flow does not name. The owner asks whether that rules the system out of the close.

It does not. The close-month skill in Anthropic's Small Business plugin names ledgers such as QuickBooks and Xero and optional tools such as Square and Stripe, and it calls these connectors "the tested paths, not a wall." A connector is a link between Claude and an outside tool. When an owner wants the flow to use a tool that isn't connected or listed, the skill tells Claude to offer `build-connector`. That skill checks the connector directory first. If the tool is not there, it connects through Zapier. It never hand-builds against a raw API. The brewer's route is to accept the `build-connector` offer and let it follow that order.